Imagine that your last `user` message marks a test run as running, Claude's reply was empty and was left out, and the run now finishes. With async tools on the Claude Messages API, don't add another message: rebuild the last one, swapping the running result for the final one. This swap suits only a final result that follows a call's first running result, so it can't be reused unchanged for progress updates. The merge key is `tool_use_id`.

```python
messages.pop()  # the last user message; no response was stored after it
last_results[final["tool_use_id"]] = final  # last_results: that message's results by id
messages.append({"role": "user", "content": list(last_results.values())})
```